**Is risk detection all-or-nothing across agents?**

*We run a couple dozen agents on self-hosted Claude Managed Agents, and several are throwaway experiments. I'd like lower review costs, but my understanding is that risk detection covers either every agent or none of them.*

You have a middle option. An administrator can select fewer agents for risk detection to review, and that selection is one of the ways to control spend. In your case, the administrator could leave the experimental agents out and keep the others selected.

The selection matters for cost because each review is a call to Claude Haiku 5.5 that your server's inference provider bills to you. Separately, checks stop at a daily spend limit of $2,000 USD at list prices.